`resources.github_repository.authorization_token_wo` is a sensitive, write-only string in the `anthropic_beta_deployment` resource of the Anthropic Terraform provider. It holds the GitHub authorization token used to clone the repository. Private repositories require it, and public ones may omit it. Write-only arguments are never stored in Terraform state or shown in plan output, and setting one needs Terraform 1.11 or later.

```terraform
github_repository = {
  url                            = "https://github.com/<owner>/<repo-name>"
  authorization_token_wo         = "<github-token>"
  authorization_token_wo_version = 1
}
```